A small business may already number its purchase orders in its own sequence, and a newly drafted order should continue that sequence where one exists. Starting a fresh series is not the approved move; asking the owner is. Claude receives this direction from the inventory-planner skill in Anthropic's Small Business plugin, whose wording is "following the owner's existing numbering if they have one — ask rather than starting a new series."